**Q: Am I right that Panther splits its work across Claude models, a smaller one for easy jobs and a different one for the hard analysis?**

Yes. Jack Naglieri, founder of the cloud security monitoring platform Panther, described that division in Anthropic's case study on the company. Panther chose smaller models like Haiku for simpler summarization tasks, which he said helps optimize costs. For more sophisticated analysis, it used Claude 3.5 Sonnet. In his words: "The flexibility to choose smaller models like Haiku for simpler summarization tasks helps us optimize costs, while leveraging Claude 3.5 Sonnet for more sophisticated analysis provides the perfect balance of performance and efficiency." Panther accesses Claude in Amazon Bedrock.